One failed check is enough to withhold a token from an agent in Claude Managed Agents. A JWT may have a trusted issuer, a valid signature, the right `typ` and `aud`, and a current time window, yet still fail on `resource`, on `aud_tenant` (where you use it), on the customer's caller policy, on scope, or on a repeated `jti`. An authorization server issues an access token only after every check on the workload authorization grant passes. The feature is in beta, by request.